Once a Flutter app is inside a Zoom Video SDK session, two kinds of work remain before it leaves. One is media and messaging, for which it uses the audio, video, share and chat helpers. The other is dealing with participant/session events and quality telemetry. The partner-built Zoom plugin in Anthropic's knowledge-work-plugins repository on GitHub recommends this order, and its call sequence shows event handling as handling `EventType` callbacks.